Some tools in the TypeScript MCP server for Claude Managed Agents (anthropics/claude-quickstarts) receive no ID as input, so they carry the job of filtering what they return themselves. The quickstart's CLAUDE.md points to `listAgents` as the example of how that filtering is done. Tools of this kind are registered in `src/tools.ts` under the scope `"listing"`, rather than `"agent"` or `"session"`.